# Getting an hour-long cache in Claude Code without a subscription login

API key users and cloud provider users start with a five-minute cache, which expires during a longer break and forces the next turn to reprocess the full input. An hour is available for the main conversation, at a higher rate for cache writes. Note that this one change leaves the other bucket alone: workflows, subagents, forks, and similar requests keep five minutes unless you configure them separately. The change itself, on Claude Code v2.1.242 or later, is to give the `promptCacheTtl` setting the value `1h`.